# Exact text in tag requests: four places where strings matter

Tag reports in the Usage and Cost Analytics API (beta, header `analytics-usage-cost-2026-08-24`) depend on two strings. The tag key names the tag, and the tag value is what a project, chat, or session was given. Mismatches in these strings show up as odd results.

| What you see | What to suspect |
| --- | --- |
| A project tag filter returns no rows | The value's case is wrong, or the key was never created |
| A project tag filter returns all usage | An empty entry on a key that was never created |
| Every `tags.claude_apps` value is `null` | The group-by, the key's spelling in code, or the tag's settings |
| A value starts with `anthropic:unknown` | A member's app sent an unmatched value |

**Case.** Project tag values are case-sensitive. A filter for `research` can come back empty if the stored value is `Research`.

**Uncreated keys.** A filter on a key that your organization hasn't created can fail in either direction. With a value, it matches nothing. With an empty entry, it matches everything.

**Reading chat and session tags.** If no row has a value, verify that the request groups by `tags.claude_apps[<key>]`, that the code looks in `claude_apps` under the key as it's stored, and that the tag is allowed on chats and sessions.

**Unmatched values.** Text that begins with `anthropic:unknown` appears when a member's Claude app sends a value that isn't among the tag's values. That text works as a filter. Filter by what the row shows and group by `actor` in place of the tag, and the result tells you whom to ask for the correct value.